A support manager at a travel company gets a chat message from a colleague containing only an identifier and the words "can you look at this one before lunch?" The identifier belongs to one of their organization's review cases, and he has no wish to scroll through the whole list to find it.

The beta Compliance API on the Claude platform has an endpoint for this, called Get Review Case. It reads one review case, selected by the ID placed in the path:

```
GET /v1/compliance/review/cases/{case_id}
```

He replaces `{case_id}` with the identifier that his colleague sent. The call is for reading. Sending a conclusion is a separate operation, Respond to Review Case, which uses `POST` on the same path with `/respond` added and closes the case. Finding cases without knowing an ID is the job of List Review Cases at `GET /v1/compliance/review/cases`.